**Q: I heard that sending session events from a limited sandbox is restricted, but my code does it today without errors. Can I leave it alone?**

Move it anyway. In Claude Managed Agents (beta), the restrictions on Claude API calls from `limited` cloud sandboxes do not all start at once. Until December 14, 2026, only the errors labeled "already fails" are in force, such as the 403 for creating, updating or deleting memories. Sending session events is not in that group. From December 14, 2026, the remaining errors reach sandboxes in stages, so a restricted call that succeeds now should still be moved out of the sandbox.